Automatic deletion of idle sessions in Claude Desktop on third-party (3P) leaves each project in place, with its files, instructions, and memory, and it leaves the user's memory too. It does delete files that Claude made in a project's chats and tasks without saving them in the project's folders. Those files are outputs of the chats and tasks, so they go when the sessions go.